Two questions decide whether a platform can begin the standard steps for adding a customer to Enterprise Frontier Safeguards (EFS) on Claude Models on Google Cloud (Google managed), currently a beta. First, is the end customer new, using the platform's product and relying on the platform's bucket? If not, the special cases apply. Second, for the very first onboarding, has admin access been put away? That means leaving the admin profile, clearing the `ANTHROPIC_AUTH_TOKEN` variable, and moving to a default workspace CLI sign-in or a different credential for onboarding calls.